**My CSV of people to invite to Claude Enterprise includes a few folks who already work here. Will the API just skip them?**

No, those rows fail. `POST /v1/organizations/invites` returns a 400 when the email address already belongs to a member of the organization, and it returns a 400 when the address has an invite that is still pending. In either case the error names the existing resource, so you can tell which member or invite caused the conflict. Have your import loop catch that response per row and continue, or filter the CSV first: compare it with your member list and with the outstanding invites from `GET /v1/organizations/invites` using `statuses[]=pending`. Both lookups work with the `read:members` scope.